**I'm treating a missing `ip_allowlist_enabled` as false in my parser. Safe?**

No, that would report the allowlist as off when the activity says nothing about it. On the Compliance API activity `org_ip_restriction_updated`, returned by `GET /v1/compliance/activities`, `ip_allowlist_enabled` is an optional boolean that states whether the organization's IP allowlist is turned on (`true`) or off (`false`) after the change. It is absent in two cases: when the change did not turn the allowlist on or off, and when the activity was recorded before the field was added. Treat a missing value as "no information about the on/off state" and use only an explicit `false` as evidence that the allowlist was switched off.